**Capturing margin without asking anyone for JSON**

The people answering setup questions for Claude for Manufacturing are quality managers, supervisors, estimators or plant managers, not IT admins, and margin is raised with them in everyday words. They are asked for their usual quoting margin and for any customer or type of job where it differs, and they are never asked to write JSON. Claude records the answers as a default with `by_customer` and `by_job_type` overrides. The `onboarding` skill calls this structure the `MFG_MARGIN_RULES` JSON shape.